**I added an MCP server called `docs` that has a `pdf` skill. Is the Claude Code command just `/pdf`?**

The name includes the server too. In Claude Code, a skill provided by an MCP server is named `<server>:<skill>`, so the `pdf` skill from the `docs` server you added is `docs:pdf`. Type that name as a command, followed by the file to run it on:

```text
/docs:pdf report.pdf
```

This runs the skill on `report.pdf`. You can also ask Claude to use the skill instead of typing the command. Servers from claude.ai connectors and plugins add a prefix to the name, which doesn't apply to a server you added yourself. MCP skills need Claude Code v2.1.331 or later.